**Q: I redact tokens from stored messages with a find-and-replace before resending the history to Claude Opus 5.6. Is that enough cleanup?**

Not by itself. When you remove secrets, personal data, or injected text from a Claude conversation history, also remove every thinking block that comes after the first place the material appears. Thinking blocks are the reasoning that the API returns in assistant turns and that your code sends back.

Suppose a token first shows up in a tool result at turn 6 of 20. Remove the token, then remove all thinking blocks from that point through turn 20, not just the one in the next reply. The cost is that Claude Opus 5.6 continues without that reasoning, and reasoning removed by your code is lost permanently.